**My Claude Code mod's pane is visible with its buttons, but pressing their hotkeys does nothing. Shouldn't they work as soon as the pane is on screen?**

Being visible isn't enough, because the pane or band also needs keyboard focus. Press Ctrl+X then Tab to give it focus, or click the pane or band if you're in fullscreen rendering. As the mod's author, you can have the pane take focus on opening by opening it from a command with this option:

```js
focus: true
```

If focus isn't the problem, the other causes are a collapsed band, another mod using the same key, or the VS Code extension, where buttons have no hotkeys.